**Dimmed `alt` text where a picture should be in Claude Code**

A mod `Image` element in Claude Code can show up as dimmed `alt` text rather than as a picture. If that happens even though the terminal is able to draw kitty graphics protocol images with Unicode placeholders, you can tell Claude Code to draw the picture anyway. The environment variable for this is `CLAUDE_CODE_FORCE_TERMINAL_IMAGES`, with the value `1`. It is intended for terminals with that capability, and some setups should leave it unset.